Customers of a label-printing utility report a crash in the build shipped in spring, but the agent sent to investigate finds nothing wrong. It is reading today's code, where that module has since been rewritten.

A repository mounted in a Claude Managed Agents (beta) session is checked out at its default branch unless told otherwise. The optional `checkout` field on the `github_repository` resource changes that, and it takes two shapes: a branch, `{"type": "branch", "name": "main"}`, or a commit, `{"type": "commit", "sha": "..."}`. The commit form suits this case, since it selects the exact state that shipped. In Python:

```python
{
    "type": "github_repository",
    "url": "https://github.com/org/label-printer",
    "authorization_token": "ghp_your_github_token",
    "checkout": {"type": "commit", "sha": "..."},
}
```

The developer replaces `"..."` with the SHA of the spring build. C# and Go name the field `Checkout`.